An organization that is exempt from tax but sees tax on its Claude Team plan invoices can get those charges refunded through a credit note. Anthropic can issue the note, and manually mark the billing account as exempt, after its Billing team reviews the organization's tax-free verification document. That document goes to the Support team via the message icon at the bottom right of the Help Center. The organization has to subscribe first, since sign-up currently offers no way to create a tax-exempt Team account.